For hard browsing tasks on the Claude Platform, a single model was the cheaper route to a given accuracy in Anthropic's BrowseComp measurements. Across the full set, which is harder than the 10 routine problems where delegation saved money, Claude Fable 5 working by itself spent 22% to 30% less to equal the accuracy of a delegated setup. The setup it undercut was the orchestrator configuration, where a lead model hands work to a worker.